A ticketing company forwards telemetry from Claude Platform to its monitoring backend. The developer entered a collector address and an authorization header months ago. Now she wants to fetch the header value through the API, and to learn whether the company's own encryption key covers these settings.

The settings belong to an OpenTelemetry destination. Its name, endpoint URLs, and request headers are encrypted with Anthropic's key, even when the organization uses customer-managed encryption keys (CMEK). Request header values are write-only and never returned in API responses, which means she can't recover the authorization value from Claude Platform. She needs to get it from wherever her team originally kept it. In her encryption inventory, the destination's name, URLs, and headers go under Anthropic's key.